Some mistakes in a Claude Messages API request with async tools are caught before Claude is called at all, and they come back as a 400 `invalid_request_error`. One such mistake is putting content like text or an image ahead of a late result, that is, an additional `tool_result` block for a call that already has a result. That 400 response carries a message containing `` `tool_result` blocks must come before other content ``.